SSH sessions, hosted in the Code tab of the Claude Desktop app, are Claude Code sessions that run on a remote host. They read the managed settings file on that remote host, which is where an administrator's `availableModels` allowlist of permitted models can come from. There is an exception: when a higher-ranked source of managed settings, such as server-managed settings from the admin console, takes priority, it governs the session instead of the host's file.